A React project, a Vue project and an Angular project can all draw on the same body of web best-practice guidance, provided the guidance is independent of any framework and gets adapted to each user's specific setup. That is the approach taken by Modern Web Guidance, a plugin for coding agents listed in the Claude marketplace.